A picture of 1920x1080 pixels in Zoom RTMS corresponds to resolution value 3, named `FHD`. The largest listed size, 2560x1440, is value 4, `QHD`, and 1280x720 is value 2, `HD`. At the low end, value 1, `SD`, means either 854x480 or 640x360. These four levels make up the `MEDIA_RESOLUTION` enum in the Zoom plugin's `rtms` skill, which is kept in the anthropics/knowledge-work-plugins repository.